**Q: A feature my MCP server relies on is marked Deprecated. That means it's already gone and I'm out of spec, doesn't it?**

It is still there. Under SEP-2596 (created 2026-04-17), a Deprecated feature remains in the Model Context Protocol specification. It is scheduled for removal, and its migration path is documented.

What is expected depends on where you stand. New implementations SHOULD NOT adopt a Deprecated feature. Existing implementations, like your server, SHOULD migrate before the feature's earliest removal date, which is the first specification revision released as Current on or after the minimum deprecation window elapses.

Look up the documented migration path and schedule the work ahead of that point. SEP-2596 is Final and preserved as a historical record, so confirm the requirements in the current MCP specification and its changelog.